**Q: For monitoring, I want a log line whenever Claude's compaction beta succeeds or fails in our C# service. What do I check, and what can go in the log?**

Look for a compaction block in the `BetaMessage` returned by `client.Beta.Messages.Create`. The method `TryPickCompaction` detects it and hands you a `BetaCompactionBlock`. Its `Content` is null if compaction failed, so a null test tells you the outcome.

Log that true-or-false result and leave the content out. Compaction content can hold secrets, so it shouldn't be written to logs or shown.

```csharp
foreach (BetaContentBlock block in resp.Content)
{
    if (block.TryPickCompaction(out BetaCompactionBlock? compaction))
    {
        Console.WriteLine($"compacted: {compaction.Content is not null}");
    }
}
```

These types come from the Anthropic C# SDK's `Anthropic.Models.Beta.Messages` namespace.